Update Bundle, the Claude Tag endpoint at `POST /v1/organizations/claude_tag/bundles/{bundle_id}` in Anthropic's beta organization API, can change a Bundle's instructions as well as its name and description. The change to instructions reaches only some sessions. Sessions that start after the change use the new instructions, and sessions that are already running keep the instructions they started with.